Priya builds a small connector that lets an assistant look up tide tables, and her friend Tomas has packaged a folder of instructions for formatting legal citations. Both want their work listed somewhere Anthropic shows it to users, and Tomas assumes the legal terms only cover server projects like Priya's. They cover both. The Anthropic Software Directory Terms apply whenever someone submits an MCP server, Skill folder, plugin, app, or other software, container, or data for inclusion in any Anthropic directory, repository, surface, or similar offering. The terms call the submitted item "Software" and the listing places "Directories." Tomas may have been thinking of the Anthropic MCP Directory Terms and Conditions, which is the prior version of these terms. His Skill folder and Priya's MCP server both count as Software under the Anthropic Software Directory Terms.